The Zoom plugin in Anthropic's knowledge-work-plugins GitHub repository is a partner-built Claude plugin for planning, building and debugging Zoom integrations. It ships a reference of Zoom's classic OAuth scopes at `skills/oauth/references/classic-scopes.md`, drawn from developers.zoom.us/docs/integrations/oauth-scopes/. Each entry gives a scope name, a short description and the APIs associated with it. The Chat category of this reference includes the scope families `chat`, `chat_channel`, `chat_contact` and `chat_event`.